**Stopping an action when an Agent SDK hook crashes**

On most events in the Claude Agent SDK, a hook callback that throws lets the action go ahead, so a crashed `PreToolUse` guard passes the tool call to the normal permission flow. If a failure should stop the action, set `"block"` on the matcher; the other accepted value is `"continue"`, and the default is `undefined`. This needs TypeScript Agent SDK v0.3.317 or Python Agent SDK v0.2.177, or later, and has no effect on `Stop`, `SubagentStop`, `TaskCompleted` or `TeammateIdle`. The option is `on_failure` in Python and `onFailure` in TypeScript, shown with your own `checkPolicy` callback:

```typescript
PreToolUse: [{ matcher: "Bash", hooks: [checkPolicy], onFailure: "block" }]
```